**Calling List Tunnel Certificates with curl**

List Tunnel Certificates, a deprecated beta endpoint of Anthropic's Admin API, can be called with curl as shown here. `$TUNNEL_ID` holds the MCP tunnel's ID, and the `anthropic-version` header is optional. The call works only during the migration window, since `/v1/tunnels` on the Claude API supersedes the endpoint.

```bash
curl https://api.anthropic.com/v1/organizations/tunnels/$TUNNEL_ID/certificates \
    -H 'anthropic-version: 2026-10-21' \
    -H 'anthropic-beta: mcp-tunnels-2026-05-19' \
    -H "Authorization: Bearer $ANTHROPIC_API_KEY"
```